"Manage your content from Claude" is the tagline of a plugin in the Claude marketplace for content held in Contentful spaces. Its page describes an app that opens those spaces to AI agents for content management work, and it names tools such as `create_entry` and `archive_asset`. The plugin is called Contentful MCP, and its address is claude.com/marketplace/plugins/contentful-mcp.